**Q: Minimal Python for reading a Slack channel's stored Claude Tag settings? Which key?**

Use an Enterprise Admin API key, placed in the `ANTHROPIC_API_KEY` environment variable. The Claude Tag API is in beta and open to Claude Enterprise organizations only. With the Python SDK, pass the channel's `slch_` ID to `retrieve`:

```python
client = anthropic.Anthropic()

channel = client.beta.organization.claude_tag.slack_channels.retrieve(
    "slch_011CZkZmRt4vNq8sHbYw2KdX"
)

print(channel.settings.enabled)
```

This is the Get Slack Channel request. The ID is the Claude Tag API's own, found by filtering List Slack Channels with Slack's IDs. Because the call doesn't send `include_inherited`, it returns stored values, and an inherited setting is `null` in the JSON.